Once a clause has been followed through a contract's amendments, some questions commonly remain. Is the clause subject to the liability cap or carved out of it? Did its section number move from one amendment to the next? Does the amended wording conflict with some other provision? Claude is directed to treat these as common checks for the "Watch items" list in a provision trace, which is Mode 2 of the amendment-history skill in Anthropic's claude-for-legal commercial-legal plugin.